# How to Fix Common Chart Problems in the Initiating-Coverage Skill

Charts made in Task 4 (Chart Generation) of the initiating-coverage skill, in `anthropics/financial-services`, are written in Python and saved with `plt.savefig()`. Each file has to meet a fixed specification: 300 DPI (dots per inch) for print quality, a width of 6-10 inches (the standard size for embedding in Word), a white background, and lossless PNG format, ready to drop straight into a Word document. The task's troubleshooting guide lists five problems and their remedies.

1. **The chart looks pixelated.** Make sure `dpi=300` is passed to `plt.savefig()`. The visual-quality checklist sets 300 DPI as the minimum and allows no pixelation or artifacts.
2. **Labels or titles are cut off at the edges.** Add `bbox_inches='tight'` to `plt.savefig()`.
3. **The colors don't look professional.** Switch to an established palette such as Tableau10, or define custom corporate colors. The checklist wants one professional color scheme held consistent across all charts.
4. **Axis labels overlap.** Rotate them, for example with `rotation=45`, or reduce the font size. When shrinking text, stay within the checklist's floor, which permits no font smaller than 9pt.
5. **There is too much white space around the chart.** Call `plt.tight_layout()` before saving.

Fixes 1, 2 and 5 combine into two lines:

```python
plt.tight_layout()
plt.savefig('chart_01_stock_price_performance.png', dpi=300, bbox_inches='tight')
```

After saving, check that the text is legible and that the image has a proper aspect ratio with no distortion, since both are also on the visual-quality checklist.